A travel-booking app already lets Claude call a public weather MCP (Model Context Protocol) server through the Messages API. Its developer now wants to add a private fare-rules server and has started sketching a separate request builder for it.

That builder is unnecessary. With an MCP tunnel on Claude Platform (research preview), a private server goes in the `mcp_servers` array like any remote one. The body and the `anthropic-beta` header keep the standard format of the MCP connector, the Messages API feature for remote MCP servers. Only the `url` is specific to the tunnel:

```python
mcp_servers = [
    {
        "type": "url",
        "url": "https://fares.YOUR_TUNNEL_DOMAIN_HERE/mcp",
        "name": "fares",
    }
]
betas = ["mcp-client-2025-11-20"]
```

Both values are passed to `client.beta.messages.create` in the Python SDK. Keep the two betas apart: `mcp-client-2025-11-20` is an MCP connector beta, while `mcp-tunnels-2026-06-22` belongs to the Tunnels API.